**Q: My understanding is that I can skip telling the email-sequence skill how many emails I want, and it will suggest a number. Is that right?**

Yes. In the email-sequence skill of the Marketing plugin, found in Anthropic's knowledge-work-plugins repository, the number of emails is an optional input. When you give no count, the skill has Claude recommend one based on the sequence type, using the skill's built-in sequence type templates.

Two other inputs are optional as well. Timing or cadence preferences describe the spacing you want, such as "every 3 days" or "weekly". Additional context can include offers, discounts or incentives, calls to action (CTAs) or landing pages to link to, available content assets, product features to highlight, and competitor differentiators to reference.